A data steward at a university has detailed documentation for admissions, enrollment and finance tables. It is too much for a single page, and she wants the main skill file describing the university's data to say where each topic lives.

The data-context-extractor skill's template, in the data plugin of Anthropic's anthropics/knowledge-work-plugins repository, handles this with Knowledge Base Navigation, a table pointing to reference files for detailed table documentation:

```markdown
| Domain | Reference File | Use For |
|---|---|---|
| [DOMAIN_1] | `references/[domain1].md` | [BRIEF_DESCRIPTION] |
| [DOMAIN_2] | `references/[domain2].md` | [BRIEF_DESCRIPTION] |
| Entities | `references/entities.md` | Entity definitions and relationships |
| Metrics | `references/metrics.md` | KPI calculations and formulas |
```

Each domain gets its own file and a brief description of its use, so admissions, enrollment and finance would take one row apiece. Two rows have fixed names: `references/entities.md` for entity definitions and relationships, and `references/metrics.md` for KPI (key performance indicator) calculations and formulas.